**Returning a 403 with a message, or letting a request through**

To refuse a request on Claude Code's self-hosted Agent Proxy and tell the session why, a request hook (the executable named `request`) writes the explanation to standard error, which becomes the body of a 403. With no text there, the 403 has an empty body. That outcome belongs to exit code 2. To hand the request on to Anthropic's usual check, even with input left unread, the hook uses exit code 0. In either case, anything printed to standard output has no effect.